**Q: Code review question. A teammate's comment reads "`max_tokens` guarantees the agent can't spend more than this on one user question." The agent runs on the Claude API with thinking and tools. Should I approve that?**

Ask for a correction first. The API enforces `max_tokens` on each request separately. One user question that triggers tool calls becomes a tool loop: Claude calls a tool, your code returns the result, and Claude continues. All of those requests make up one assistant turn, which ends only when Claude gives its full response. If the turn takes six requests, the limit is applied six separate times, so it puts no bound on the turn as a whole.

What your teammate probably wants is a task budget, which gives Claude a target for the entire turn.